Calling `client.Beta.Sessions.Events.StreamEvents(ctx, session.ID, anthropic.BetaSessionEventStreamParams{})` sets the starting line for what a Go client will see of a Claude Managed Agents turn. The server-sent events (SSE) stream it opens delivers only events that occur after that moment. For this reason the call goes ahead of `client.Beta.Sessions.Events.Send` with the user message. Both methods are in the beta namespace of the Anthropic Go SDK.

```go
stream := client.Beta.Sessions.Events.StreamEvents(ctx, session.ID, anthropic.BetaSessionEventStreamParams{})
defer stream.Close()

// params is an anthropic.BetaSessionEventSendParams holding the user message
if _, err := client.Beta.Sessions.Events.Send(ctx, session.ID, params); err != nil {
    panic(err)
}
```